**Policy names in Claude Code auto mode denials**

`[Destructive or Unwanted Actions]`, `[Sensitive Information Leakage]`, `[Unauthorized Access]`, `[Undermining Oversight]` and `[Unsanctioned Communication]` are labels that can appear on a denial in Claude Code auto mode. Auto mode runs without routine permission prompts by sending tool calls through a classifier. When a denial carries one of these five names, the server-side classifier blocked the call, and the reason it gave is a broad policy.